**Reco connector: threat and event tools**

The Reco connector in the Claude marketplace gives Claude a set of tools for querying a Reco tenant through Reco's MCP (Model Context Protocol) server. Six of the listed tools concern threats and events:

```
list_events
list_threat_alerts
get_threat_alert
list_threat_detection_policies
list_exclusions
list_audit_logs
```

Among the 24 tools shown for the connector, `get_threat_alert` is the only one whose name begins with `get_`; the rest begin with `list_`.